An operations lead at a logistics firm hears that a colleague at another company opens a route-planning app straight from a page in Claude. On his own account, the same kind of app only appears after he asks Claude for it.

The colleague is using an MCP App entry point, which lets Claude list a connector's app on the Artifacts page. Three limits decide who gets this:

- The organization must have access to entry points.
- The connector must be a Verified directory connector or a custom connector. A connector installed from a Community listing can't have entry points.
- The user needs the unified Claude experience, which combines chat and Cowork.

If any of these is missing, the app still works, and people open it by asking Claude for it in a conversation.